`claude-opus-5-6` identifies Claude Opus 5.6 in Claude Platform requests. This model is positioned for complex projects, with long-running agentic coding and knowledge work as its stated strengths. Pricing is $4 per million input tokens and $20 per million output tokens, half the rates of Claude Fable 5.2. Any organization that uses zero data retention should check the data retention requirements before it chooses Claude Opus 5.6.